Tired of requests to approve new package sites, an IT lead named Farah opened task commands up to all hosts on her Windows fleet. Since then, one command-line tool that Claude runs has been connecting without the proxy.

The cause is the `*` she put in `allowedEgressHosts` for Claude Desktop on 3P. When that key holds a list of hosts, commands in the sandboxed shell (the isolated environment where a task's commands execute) reach the network only through a filter inside the sandbox, and a program that ignores proxy variables has no route around it.

A list containing `*` turns the filter off, so commands make their own connections. On macOS and Windows they then get the proxy setting only as `HTTPS_PROXY`, `HTTP_PROXY` and `NO_PROXY`, and a program that ignores those variables connects directly. Farah gets the filter back by replacing `*` with named hosts.